**Can someone paste a full command for starting a runner, tied to just my account, with Anthropic handling git?**

Run this in a shell on the runner host, filling in the two placeholders:

```bash
claude self-hosted-runner --environment-secret-file '/etc/claude/environment-secret' --base-dir '<writable-dir>' --lock-to-account '<your-email>' --use-anthropic-git-proxy
```

It starts a Claude Code self-hosted runner locked to your account with the Anthropic git proxy on, so the runner asks Anthropic to serve git for its sessions. Run it as a dedicated user or in a container, never as your own user, because the last flag deletes and replaces that user's global git config without a backup. The host needs Claude Code v2.1.267 or later and Git 2.32 or later; the required `--capacity 1` is the default. Self-hosted environments are in public beta on Team and Enterprise plans.